"I typed a long explanation when I signed off," insists an administrator at a car-wash chain. The developer of the chain's reporting job can't find the text in anything that the job downloads, and considers at least adding a "has explanation" badge.

The explanation is the attestation's comment. When someone attests on the Security posture page in claude.ai, the page can ask a question and sometimes requires an answer. It stores that answer with the attestation as a comment of up to 2,000 characters. The Compliance API delivers it through neither route. The endpoint for current results returns no comments, and an Activity Feed activity never contains a comment or reveals whether one exists. The badge can't be built from this data either, so the developer should drop both the text field and the badge from the report.